**Component path keys in a Claude Code `plugin.json`**

The component keys of a Claude Code plugin manifest, including `skills`, `agents`, `hooks`, `lspServers`, `outputStyles` and the `themes` and `monitors` keys under `experimental`, can point at paths inside the plugin:

```json
{
  "name": "deploy-tools",
  "skills": ["./extra-skills/"],
  "agents": ["./agents/reviewer.md"],
  "hooks": "./config/extra-hooks.json",
  "lspServers": "./.lsp.json",
  "outputStyles": "./styles/",
  "experimental": {
    "themes": "./themes/",
    "monitors": "./config/monitors.json"
  }
}
```

In this example `skills` and `agents` take arrays, and the other keys take a single string. `claude plugin validate` passes only when the plugin directory contains every one of the referenced paths.